**Explaining a larger subscription**

Grace works in procurement and notices that the company's Claude subscription has more higher-level seats than it did last quarter. She has been digging through chat threads to learn when the change was made and for how many seats.

An administrator can pull the record from the Compliance API. The activity type `seat_tiers_purchased` shows that seat tiers were purchased or upgraded on a subscription:

```
GET /v1/compliance/activities?activity_types[]=seat_tiers_purchased
```

The quantities are in `item_allocations`, a map from item type to a number. It gives the desired seat tier allocations. The map is optional and nullable, so a report has to cope with activities where it is missing or `null`. Each activity has an `actor`, and the optional `created_at` field may also be present.